A new security lead at a bike-share operator finds an old accepted risk on a Claude setting and asks who approved it and from which browser. The likely approver's account was deleted months ago, and the developer assumes the trail went with it.

The Compliance API Activity Feed still holds it. Accepting a risk is one kind of attestation, a person's recorded statement about a control on the Security posture page in claude.ai. For a Claude Enterprise organization, each attestation activity that a person caused records their user ID, their email address at the time, and the request's IP address and user agent.

Any key that covers the organization and holds `read:compliance_activities` or `read:org_audit` can read those values, even after the person leaves the organization or their account is deleted. They are personal data. The activity never includes the comment saved with the attestation.